A due-diligence tool for investors has one agent doing everything: reading financials, checking competitors and writing the summary. The developer has since built specialist agents and wants the lead agent to hand them work.

Claude Managed Agents covers this with the optional `multiagent` field passed to `agents.create()`. It takes this shape:

```ts
multiagent: {
  type: "multiagent_20261001",
  subagents: { type: "enabled", predefined_agents: [/* ... */] },
  workflows: { type: "enabled" },
}
```

`predefined_agents`, inside `subagents`, is the roster: the agents that the lead agent may delegate to. The financial, competitor and writing specialists go in that list. `workflows` controls dynamic workflows, which are on unless disabled, so a developer who does not want them has to turn them off explicitly. For workflow runs, the developer also adds the corresponding line to the agent's system prompt.